**Briefing: Bluesky Posts Skills by Automations.app**

Bluesky Posts Skills by Automations.app is a plugin in the Claude marketplace. It packages fifteen writing workflows for people who prepare content for Bluesky.

*Scope.* The marketplace listing describes the fifteen workflows as covering six areas: drafting, accessibility, threads, editorial planning, public evidence and review. All of them are "instruction-only". The plugin has no live integration with Bluesky, and it does not post, so publishing stays outside what it does.

*Relationship to Bluesky.* Although Bluesky's name is in the title, the skills were developed independently by Automations.app for use with Bluesky. The listing states that they are "Not affiliated with, sponsored by, or endorsed by Bluesky."

*Maker and classification.* Automations.app is named as the maker, and the marketplace files the plugin under two categories, Marketing and Websites.

*Developer tier.* The plugin carries the Verified tier. In the Claude marketplace, Verified plugins come from developers whose identity Anthropic has verified. Three organizations therefore appear on the listing in different roles: Automations.app built the skills, Anthropic verified the developer's identity, and Bluesky is the service the skills are written for, with no affiliation, sponsorship or endorsement on Bluesky's part.